# Design note: packages and MCP servers for a coding agent on Claude Managed Agents

**Context.** A coding agent runs in a Claude Managed Agents (beta) cloud environment with `limited` networking. It installs dependencies while it works and calls one MCP server that our team operates.

**Threat considered.** The environment decides which hosts are reachable, and it does not distinguish downloads from uploads. Any allowed host can receive a `git push` or a published package from the sandbox. Commands may also carry credentials of their own, even ones hidden in content the agent has read. Every reachable host is thus a route that a prompt injection could use to copy files out.

**Decision 1: `allow_package_managers` stays `false`.** Enabling it would open the package manager hosts, among them the whole of `github.com`, `gitlab.com` and `bitbucket.org`, every repository and path included. Strangers can publish there, and sandbox code can upload there. Since our installs happen at run time, we name only the required registry hosts in `allowed_hosts`. If we later list packages in the environment's `packages` setting (C#, Go: `Packages`), the value must become `true`, because that setting requires it.

**Decision 2: the MCP server's host goes in `allowed_hosts`.** With `allow_mcp_servers` off, an unlisted MCP host causes the session creation request to be rejected, and a session update that changes `mcp_servers` faces the identical check. We accept that sandbox code can reach this host as well.